The proposal-builder skill's output template, part of Anthropic's Small Business plugin, has compliance lead when the document is a response to an RFP (request for proposal). A "Compliance check" sits just below the price in the owner's review, because a perfect price on a non-compliant submission loses. The template's made-up example checks insurance (a USD 2M umbrella), license, references and prevailing wage. It also records "Due Aug 8, 2 pm, submitted via county portal. Page limit 15; we're at 12."